**Narrowing a Claude Tag domain entry by several criteria at once**

One item from each list is enough, but every list must be satisfied. Under the object below, a `PUT` to `example.com` on port 8080 fits, and a `GET` to the same host and port doesn't.

```json
{"hosts": ["example.com"], "ports": [443, 8080], "methods": ["POST", "PUT"]}
```

This is the `match` object of a domain entry (allow or block rule) in the beta Claude Tag API for Claude Enterprise organizations. Besides the always-required `hosts`, it takes `ports` (1 to 65,535), `methods` (Ruby: `http_methods`) and `path_patterns` (Java, PHP: `pathPatterns`; C#, Go: `PathPatterns`).